**Where a relative plugin path starts from**

When a plugin folder is written as `"./plugins/my-plugin"`, the Claude Agent SDK needs a starting point to find it. That starting point is the `cwd` option, so the same relative string can lead to different folders under different `cwd` values. Writing the complete location, for example `"/home/user/plugins/my-plugin"`, is the absolute alternative. Either style is valid as the `path` of an entry in the `plugins` option, which loads Claude Code plugins from local directories.